**`autoAllowBashIfSandboxed` in the TypeScript Agent SDK**

`autoAllowBashIfSandboxed` is a boolean field of `SandboxSettings`, which is passed as the `sandbox` option of `query()` in the TypeScript Agent SDK. Set to `true`, it auto-approves Bash commands when the sandbox is enabled. The field defaults to `false`, and that default requires Agent SDK v0.3.324 or later. On those versions, turning on the sandbox alone does not auto-approve Bash commands.

```typescript
options: {
  sandbox: { enabled: true, autoAllowBashIfSandboxed: true }
}
```